Active and paused deployments both come back when the Claude API's `GET /v1/deployments` endpoint (Managed Agents beta) is called without a filter on their state. To see only one group, pass `active` or `paused` in the optional `status` query parameter. This filter is not the way to reach archived deployments: that job belongs to `include_archived`, and a single request cannot carry both `include_archived` and `status`.

```
GET /v1/deployments?status=active
```